An unapplied proposal is a Claude API cost change that is written up but not shipped. Tradeoff levers (effort, budgets, model choice) stay in this state whenever they touch a code path that no eval exercises, because the existing eval cannot show whether quality held there. Free wins, such as prompt caching, are treated more leniently on the same uncovered path: they can be applied and measured on cost only, provided the result is labeled as cost-only.